**An empty `data/` with the right permissions**

User `65532` and group `65532` own a rebuilt `data/` directory for a Claude Enterprise MCP tunnel on Docker Compose, and its mode is `0700`. When you have no current backup to restore, a single command sets all three:

```bash
sudo install -d -m 0700 -o 65532 -g 65532 data
```

Once the directory exists, the connect token is stored again while the stack stays stopped. These are the first two steps of "Rebuild without a backup".